A lab data manager inherits a shared drive full of instrument exports: some vendor files, some spreadsheets, some PDF reports. She wants all of them in one standard format and wonders whether one tool can cover the mix.

The instrument-data-to-allotrope skill, part of the Bio-Research plugin in Anthropic's knowledge-work-plugins GitHub repository, states that it can convert any instrument data that maps to an Allotrope schema. It covers such a mix because it parses in three tiers. Native parsers from the allotropy library give the highest fidelity and are validated against vendor-specific formats. A flexible fallback parser handles any tabular data (CSV, Excel, TXT) by mapping columns to fields of ASM, the Allotrope format the skill converts to. PDF extraction pulls tables out of PDFs and then applies the flexible parsing to them.